**Asking for small-business work without knowing skill names**

A request such as "Which invoices are overdue, and which ones should I follow up on first?" contains no skill name, and it doesn't need one, because Claude matches the wording to a suitable skill. When the match misses the intended job, the fallback is to enter `/` in the chat bar and select the skill by hand. Both routes work with the Claude Small Business plugin, which requires a Pro, Max, Ultra, Team or Enterprise plan.